**Eighteen block objects that can open in a Claude stream**

When a new block begins in a streamed response from the beta Claude Messages API, it can be any of 18 objects: `BetaTextBlock`, `BetaThinkingBlock`, `BetaRedactedThinkingBlock`, `BetaToolUseBlock`, `BetaServerToolUseBlock`, `BetaWebSearchToolResultBlock`, `BetaWebFetchToolResultBlock`, `BetaAdvisorToolResultBlock`, `BetaCodeExecutionToolResultBlock`, `BetaBashCodeExecutionToolResultBlock`, `BetaTextEditorCodeExecutionToolResultBlock`, `BetaToolSearchToolResultBlock`, `BetaMCPToolUseBlock`, `BetaMCPToolResultBlock`, `BetaContainerUploadBlock`, `BetaCompactionBlock`, `BetaFallbackBlock` or `BetaMCPToolListingBlock`. The event that delivers this object is `content_block_start`, and the object sits in its `content_block` field beside the numeric `index`.